# Questions developers ask about Code sessions in Claude Desktop on 3P

**Do I sign in to the company's MCP servers from my Code session?**
Connection and authentication for the servers in `managedMcpServers` are handled by the Claude Desktop app. The same managed servers are available in Code, and your session sees nothing of them except the resulting tool list.

**My administrator wrote organization-wide instructions. Is my `CLAUDE.md` ignored now?**
No. Your `CLAUDE.md` instructions still apply. The content of `organizationInstructions` is appended to the system prompt of the Code session, following the prompt that Claude Code itself supplies.

**Which model performs the safety check in Auto mode?**
Claude Code has a built-in safety check for Auto mode, and the administrator key `autoModeClassifierModel` sets its model until that check ends. The key is not always the last word. Claude Code managed settings that define `CLAUDE_CODE_AUTO_MODE_MODEL` can take priority over it.

**Will the Claude Code engine inside the app update itself?**
It never does. The version of the embedded engine is managed by the updater of Claude Desktop, and this is true whether or not `disableAutoUpdates` is set.

**Then what does `disableAutoUpdates` change in Code?**
It affects plugins. With the key set, automatic plugin updates stop in local Code sessions. The exception is a user who sets Claude Code's `FORCE_AUTOUPDATE_PLUGINS` variable, in which case the key does not stop them.